A support lead who is new to incident work is browsing Anthropic's oncall-kit repository on GitHub, and she wants to see how a whole alert investigation reads from start to finish. One file that shows this is `test-fixtures/corpus/threads/INC-2013.md`, a test fixture labeled fictional, so it describes no real outage.

In the made-up thread, dated 2026-05-10, an alerts bot reports that `mq-depth` is firing. An engineer named Priya Shah first suspects slow upstream CI, then rules that out because pipeline durations are normal. She checks the `mq.depth` metrics panel and searches the coordinator logs:

```
grep 'lease\|lock' coordinator.log
```

She also checks the releases feed for a deploy that touched the coordinator. Her root cause is "queue depth growing: giant PR serialized batches," and her fix is "split batch config." At the +29m mark, metrics are back to baseline and she resolves the incident.